To compare per-share ranges from several valuation methods on one scale, each range can be laid out as a horizontal bar running from low to high, crossed by two vertical lines: red dashed for the current price and black solid for the target. Color identifies the method, with orange for precedent transactions, green for trading comps and blue for discounted cash flow. This display is called the valuation football field, and Step 5 of Task 3 in the initiating-coverage skill (anthropics/financial-services) specifies its color code.